**The plugin is gone, but its commands still fire**

Hana uninstalled a misbehaving plugin from her laptop at noon. An hour later, its automatic commands were still running in the remote session that she had opened that morning on the team's Linux server.

This is expected in Claude Desktop SSH remote sessions, where the Claude Code engine and copied plugin hooks run on the host. New sessions start without a plugin that was turned off or removed on the device, but running sessions can keep its hooks.

Policy changes have the same timing. A change to `allowManagedHooksOnly` or `disableAllHooks` in a device's Claude Code managed settings, or to `disableSideloadFlags` in a host's, applies only to sessions that start after it.

To be sure that the hooks have stopped, Hana or her administrator ends the session's Claude Code engine on the host.